**When the VS Code extension has no Claude Code build for your machine**

The Claude Code extension for VS Code carries a bundled copy of Claude Code. If nothing in that bundle was built for the computer it runs on, a conversation can show:

```text
Claude Code couldn’t start. The program for this computer, the Linux (linux-x64) build, couldn’t be found. Try reinstalling the extension.
```

The build named in the text is the one the computer requires. This is the conversation wording of the error that otherwise reads `The Claude Code program for this computer, the Linux (linux-x64) build, could not be found.`